Who manages your Claude deployment on Google Cloud affects which steps you follow. Claude Models on Google Cloud (Google managed) calls for the Google Cloud setup steps for platforms, while the (Anthropic managed) variant is listed with no separate route, like the Claude API and Claude Platform on AWS. Amazon Bedrock (bedrock-runtime) is the other exception, with its own guide that covers both applying and setup. All five platforms support, in beta, offering Enterprise Frontier Safeguards (EFS) to your customers.